**`DeleteAccountTelemetryDestination` and `TestAccountTelemetryDestination`**

`DeleteAccountTelemetryDestination` and `TestAccountTelemetryDestination` are IAM actions on Claude Platform on AWS that act on one telemetry destination, identified by `{id}` in the route:

```text
DeleteAccountTelemetryDestination
  DELETE /v1/organizations/telemetry_destinations/{id}
TestAccountTelemetryDestination
  POST /v1/organizations/telemetry_destinations/{id}/test
```

Their scope is the account. A workspace ARN placed on either action has no effect, so a policy statement for them specifies `Resource: "*"`.